Wen, who builds tools for a newsroom, thinks it would be neat to grant access by chat room: anything asked in the sports room reaches the scores service. In the example config of the Claude Tag gateway sample she spots a commented-out block that seems to do this.

That block is `channel_principals`, a mapping keyed on the token's `slack_channel_id` claim. It is possible because a custom endpoint verifies the full token itself and so can authorize on any claim. However, the README of anthropics/claude-tag-wif-gateway-sample ranks it the weakest option: a channel mapping checks neither the agent nor the organization, and it accepts a matching channel ID from any organization.

The README prefers subject checks instead. Wen can pin exact agent subjects under `principals`, or require her organization's subject prefix through `organization_principals`, and leave `channel_principals` commented out as the example config ships it.